**A pairing session on a token tally**

Priya and Mateo were extending a Python script that measures how many tokens a set of prompts consumes. The script uses the OpenAI SDK, and `client` is an `OpenAI` client whose `base_url` is `https://api.anthropic.com/v1/`, which sends calls through Anthropic's OpenAI SDK compatibility layer.

Mateo asked first whether `claude-haiku-5-5` could join the list. Priya said it could, since OpenAI SDK compatibility is available on every Claude model, and the Claude API offers it through the Messages API with Available status. She added that the layer suits this kind of comparison work, because it is aimed at testing rather than long-term production use.

They looked at the core of the loop:

```python
response = client.chat.completions.create(
    model="claude-haiku-5-5",
    messages=[{"role": "user", "content": "Explain DNS in two sentences."}],
)

usage = response.usage
print(usage.prompt_tokens, usage.completion_tokens, usage.total_tokens)
print(response.choices[0].finish_reason)
```

"Those three counters are fully supported," Priya said, pointing at `usage.prompt_tokens`, `usage.completion_tokens` and `usage.total_tokens`. Mateo wanted extra columns drawn from `usage.prompt_tokens_details` and `usage.completion_tokens_details`. Priya told him to skip them, as the layer always leaves both empty and supplies no finer breakdown.

His last idea was to average over several answers per call. She explained that `choices[]` never holds more or fewer than one entry, and that `n` must be exactly 1, with any other value returning a 400 error. Reading `choices[0]` is therefore enough, and its `index` and `finish_reason` are both fully supported. They wrapped the call in an outer loop to collect repeat samples.